A finance systems admin, Owen, is about to hand Claude a data warehouse credential, but only the analytics group needs it. He knows that in Claude Tag the first credential added for a service from the **Claude's connectors** tab is on in every Slack workspace and channel once saved, and he wants less than that.

Claude Tag gives him three routes:

- **One workspace or channel from the start:** connect the service from that place's page instead of the tab.
- **Some channels:** add it from the **Claude's connectors** tab, then restrict it on its page.
- **Off everywhere until he chooses where it applies:** add it to a new bundle instead.

If analytics works in a single channel, the first route fits. If Owen hasn't settled the list of channels yet, the new bundle keeps the credential off until he does.